Spending 40% less on food while serving the same neighbors was the result reported for one partner agency of a Texas food bank. Many partner agencies had been buying supplemental food from grocery stores at retail margins. According to Anthropic's case study, this agency became the first to buy through Montgomery County Food Bank, a change that followed a comparison of its purchases against the food bank's at-cost prices in Claude in Excel.